**`prefix_binding_mismatch` and `model_binding_mismatch`**

`prefix_binding_mismatch` entries in a Claude API response mark thinking broken by edits to earlier history, and they are the only metric for harness edits under preserved thinking on models such as Claude Mythos 5.1. `model_binding_mismatch` entries come from a separate check, when a conversation moves to a model that cannot read an earlier thinking block. Those are expected, unbilled, not a harness bug, and not a 400 in any test to date. They are still lost reasoning, so count and report them apart from prefix breaks.